The `tool` field of a `tool_addition` or `tool_removal` block identifies what is offered or withdrawn in Claude's beta mid-conversation tool changes. Unless the block defines a tool in the message, the field holds one of three references. `tool_reference` with `name` points to a tool declared in `tools`. `mcp_tool_reference` with `server_name` and `name` points to one MCP connector tool. `mcp_toolset_reference` with `server_name` points to a whole MCP toolset. The first form is:

```json
{"type": "tool_reference", "name": "get_weather"}
```